**The example query in the Claude Cookbook SQL notebook**

The query below is the output shown in the Claude Cookbook notebook "How to make SQL queries with Claude", where the model is set to `claude-opus-5-5`:

```sql
SELECT name, salary
FROM EMPLOYEES
WHERE department = 'Engineering';
```

Claude produced it after receiving the schema of the `employees` table (columns `id`, `name`, `department` and `salary`) together with the question "What are the names and salaries of employees in the Engineering department?" It selects the two requested columns and filters on the department value.